**`vaults().credentials().create` in the Anthropic Java SDK**

`client.beta().vaults().credentials().create(...)` adds a credential to a Claude Managed Agents vault, the object that stores MCP server credentials. This beta method takes two arguments. The vault ID comes first, as a positional argument. A `CredentialCreateParams` comes second, with a `displayName` and an `auth` value.

```java
var credential = client.beta().vaults().credentials().create(vault.id(),
    CredentialCreateParams.builder()
        .displayName("Alice's Slack")
        .auth(oauth)
        .build());
```

In this example, `oauth` is a built `BetaManagedAgentsMcpOAuthCreateParams` that describes an OAuth credential for an MCP server.